**Attributing coding-agent traffic to two different customers**

Two end customers can't share a running Claude Agent SDK or Claude Code process if their requests are to be attributed separately, because custom headers are process-wide. Launch one process for customer A and another for customer B. Both must use a credential belonging to the organization where the user profiles were created, not a claude.ai login. On Amazon Bedrock the path differs: reach out to your account team. Elsewhere, each process carries its customer's `uprof_` ID in the custom header `anthropic-user-profile-id`.